In a cabinet shop's assistant, saved cut lists come back numbered from zero with a colon after each number, because that was the quickest loop to write. The developer now wants the output to follow the recommended layout for the memory tool, the Claude API feature that lets Claude read files the application keeps between conversations.

For a `view` command on a file, the result opens with the header `Here's the content of {path} with line numbers:`. Every following line gets a number, starting at 1, right-aligned in a field 6 characters wide and padded with spaces. A tab separates that number from the content:

```text
Here's the content of /memories/cut_list.txt with line numbers:
     1	Side panels: 2
     2	Shelves: 4
```

Line 1 therefore has five leading spaces and line 100 has three. This format is a recommendation, and a handler can return different text when the application requires it.